**Forum answer: "What does the second `--message` in this old script do?"**

> I inherited this command, and it prints a single letter. Why?

```bash
ant messages create \
  --model claude-opus-4-5-20251101 \
  --max-tokens 1 \
  --message '{role: user, content: "What is Latin for ant? (A) Apoidea, (B) Rhopalocera, (C) Formicidae"}' \
  --message '{role: assistant, content: "The answer is ("}'
```

`ant messages create` calls the Claude Messages API from a shell, and each `--message` flag adds one message. The same body could be passed as YAML through a `<<'YAML'` heredoc with the keys `model`, `max_tokens` and `messages`.

Your second message has the `assistant` role and comes last, which makes it a prefill. The author wrote the start of the response, and Claude carries on from there. Developers use this to fix the opening format or to skip a preamble, on Claude 4.5 and earlier models that aren't retired on their platform.

Two choices produce the single letter. The prefill ends just before the letter, so Claude Opus 4.5 writes the letter first, and `--max-tokens 1` ends the response after one output token. The `stop_reason` is therefore `max_tokens`. Raise the limit if you ever want a longer answer.

The response's `text` is `C` alone because the API returns only the continuation. If something downstream needs `The answer is (C`, your code has to concatenate the prefill and the `text` value.

Be careful when you update the model. Claude Opus 4.5 is deprecated on Anthropic-operated platforms, Claude Sonnet 4.5 is retired on them, and the recommended replacements for both refuse a prefill. A migrated script should end with the `user` message and use an alternative, such as a system prompt that asks for only the letter. That instruction doesn't guarantee how the response starts, so check the text in code.